Whether you supply a credential for a tunneled MCP server depends on the server, not the tunnel. MCP tunnels on Claude Platform (research preview) transport requests upstream without authenticating to the destination. For a server that is open, disregard the credential prompt on its card in the Claude Console's Create session dialog box for Claude Managed Agents. For one protected by OAuth or a bearer token, follow the prompt shown. **Connect** saves a credential in a vault. **Needs vault** means adding, under **Credential vaults**, a vault whose credential matches the URL on the card's **Resolves to** line.